The platform lead at an insurance firm approves additions to a Claude-based claims assistant by trying two prompts and seeing whether the replies look fine. She wants a sign-off form that every reviewer applies the same way.

The additions are Agent Skills, which are directories containing a `SKILL.md` file and any bundled files. For enterprise deployment, approval gates should cover five evaluation dimensions:

1. **Triggering accuracy:** the Skill activates for the right queries and stays inactive for unrelated ones.
2. **Isolation behavior:** it works correctly on its own.
3. **Coexistence:** adding it doesn't degrade other Skills.
4. **Instruction following:** Claude follows its instructions accurately.
5. **Output quality:** the results are correct and useful.

She can give the form one row per dimension. The gates should be established before any Skill is deployed, so a claims Skill clears all five before adjusters use it.